A customer service agent built on Claude should not bind the company to a deal it has no authority to make, so one guardrail is to avoid contractual commitments, covering both promises and agreements. Keeping the conversation on your own brand, with no reference to other companies' offerings, is the job of a competitor mention filter. Responses should also be cleared of personally identifiable information unless including it is both explicitly required and authorized, which is the PII removal guardrail.